**Path to the error type on an errored batch item**

*`TryPickErrored(out var failed)` returns true for one of my Claude batch requests. I went looking at `failed.Error` for the type. Am I at the right depth? C# SDK.*

Go one level deeper. For an errored Message Batches result in the Anthropic C# SDK, the type sits under two `.Error` properties, and you read it by calling `.Raw()` on `Type`. The full expression is `failed.Error.Error.Type.Raw()`. Print it next to `item.CustomID`, the label you gave the request, so the log line shows which request errored:

```csharp
await foreach (var item in client.Messages.Batches.ResultsStreaming(batch.ID))
{
    if (item.Result.TryPickErrored(out var failed))
    {
        Console.WriteLine($"{item.CustomID}: {failed.Error.Error.Type.Raw()}");
    }
}
```